Keepers at a zoo notice that Claude behaves differently from one Slack channel to the next. The developer has been clicking through admin screens and copying values into notes to work out why.

An audit through the Claude Tag API replaces the notes. This beta API, limited to Claude Enterprise organizations, covers Claude Tag (Claude as a teammate in Slack), and auditing shows which settings apply and where each comes from. A key with `read:claude_tag` is enough to start, here in Python:

```python
import anthropic

client = anthropic.Anthropic()

for workspace in client.beta.organization.claude_tag.slack_workspaces.list():
    print(f"{workspace.id}: {workspace.slack.workspace_id}")
```

A channel's `settings` field holds only what it stores, not what it inherits, and `sources` names the level behind each stored value. Each setting has its own values, limits and inheritance rule. A channel's instructions add to its workspace's, while a channel can turn Claude on although its workspace keeps Claude off.